**Q: We're planning our migration off MCP Roots, Sampling and Logging. Is the one-year window a hard stop, or can support run longer than that?**

Support can run longer, on one condition. SEP-2577, the Model Context Protocol (MCP) proposal created on 2026-04-14, keeps the three features fully functional in all specification versions released within one year of the version that includes the SEP. Each of those later versions in turn supports Roots, Sampling and Logging for one year after its own release. That gives implementations an extended migration window before the features are fully removed.

The condition is that this extension assumes the one-year-per-version support policy, which was proposed in a separate SEP and is not established by SEP-2577. Check the current MCP specification and its changelog before fixing dates in your plan.